**Is the Zscaler MCP Server plugin something Anthropic has actually checked, or is it just sitting in the Claude marketplace with no label?**

It has a label. Zscaler MCP Server is a plugin listed in the Claude marketplace on claude.com, and its listing is marked "Anthropic verified". Anyone browsing the marketplace's plugin pages can find it at https://claude.com/marketplace/plugins/zscaler-mcp-server, where the "Anthropic verified" mark appears next to the plugin's name. The same listing has a "Plugin source" entry with a "View source" link, which points to the source of the Zscaler MCP Server plugin.